# Access review: IAM permissions for a Safety Case review team

A team using Enterprise Frontier Safeguards (EFS, in beta) with a customer-owned Amazon S3 bucket proposed these grants so that reviewers could read Transcripts and Safety Cases and write responses:

```text
s3:GetObject            whole bucket
s3:ListBucket           no condition
kms:Decrypt             bucket's key
s3:PutObject            review-responses/*
Response encryption:    the team's own separate KMS key
Where to apply:         edit the roles that the setup file creates
```

**Read scope is too wide.** Limit `s3:GetObject` to `transcripts/`, `review-cases/`, `review-responses/`, `review-summaries/`, and `review-notices/`. Give `s3:ListBucket` an `s3:prefix` condition covering only those five prefixes. S3 access to any other prefix should not be granted. `kms:Decrypt` on the key is correct.

**Writing is missing a permission.** `s3:PutObject` on `review-responses/*` is right, but writers also need `kms:GenerateDataKey` on the key.

**The separate key must go.** Anthropic can't read a response stored under another KMS key, so responses use the bucket's default encryption.

**The change is in the wrong place.** These permissions belong in your own users' IAM policies. The resources created by the setup file from the Claude Console stay as they are.

**Version history is optional.** Reviewers who must see a file's earlier versions need two more actions, under the same prefix limits.

The corrected list:

```text
Read:      s3:GetObject (five prefixes)
           s3:ListBucket (s3:prefix condition, five prefixes)
           kms:Decrypt (key)
Versions:  s3:GetObjectVersion, s3:ListBucketVersions (same limits)
Write:     s3:PutObject (review-responses/*)
           kms:GenerateDataKey (key)
```